Supported models for Anthropic SDK middleware, the hook that intercepts and modifies requests and responses, are these, grouped by name:

- Fable: `claude-fable-5-2`, `claude-fable-5-1`, `claude-fable-5`
- Mythos: `claude-mythos-5-2`, `claude-mythos-5-1`, `claude-mythos-5`, `claude-mythos-preview`
- Opus: `claude-opus-5-6`, `claude-opus-5-5`, `claude-opus-5`, `claude-opus-4-8`, `claude-opus-4-7`, `claude-opus-4-6`, `claude-opus-4-5-20251101`
- Sonnet: `claude-sonnet-5-6`, `claude-sonnet-5-5`, `claude-sonnet-5`, `claude-sonnet-4-6`
- Haiku: `claude-haiku-5-5`, `claude-haiku-4-5-20251001`

The list contains 20 model IDs in total.